Ten seconds is the wait to leave between two tests of the same telemetry destination in the Claude API. The interval is stated for tests of one destination, and a test that follows too quickly may get a 429 status in reply. This applies to "Test a Telemetry Destination", one of the beta Telemetry Destinations endpoints:

```
POST /v1/organizations/telemetry_destinations/{destination_id}/test
```